**Q: Our agents are still on claude-sonnet-4-6 and claude-haiku-4-5-20251001. Must we upgrade before trying multiagent orchestration in Claude Managed Agents?**

No upgrade is needed, since both models are supported. Multiagent orchestration, the beta feature that coordinates multiple agents within one session, supports these models:

- **Haiku:** `claude-haiku-5-5`, `claude-haiku-4-5-20251001`
- **Sonnet:** `claude-sonnet-5-6`, `claude-sonnet-5-5`, `claude-sonnet-5`, `claude-sonnet-4-6`
- **Opus:** `claude-opus-5-6`, `claude-opus-5-5`, `claude-opus-5`, `claude-opus-4-8`, `claude-opus-4-7`, `claude-opus-4-6`, `claude-opus-4-5-20251101`
- **Fable:** `claude-fable-5-2`, `claude-fable-5-1`, `claude-fable-5`
- **Mythos:** `claude-mythos-5-2`, `claude-mythos-5-1`, `claude-mythos-5`, `claude-mythos-preview`

The beta header is `managed-agents-2026-04-01`. If you run on Amazon Bedrock, note that the agent's `multiagent` block takes only the `coordinator` type there, and advisor models are not available.